An advisor with several households to review this month wants to run his eye down each one's accounts without relearning the layout every time.

The estate-and-tax-brief skill in Anthropic's Claude for Financial Advisors plugin fixes the shape of its comparison table for this reason. The table has one row per account or position and four columns, with these headings in this order: Account / Position, Intended per plan, Actual titling / beneficiary, and Match?. The skill tells Claude to keep the headings as written and to put nothing between them. Anything extra, whether a value or a note, goes after Match?. The stated rationale is that advisors read this table across households, and the same four columns in the same order make it scannable at a glance. If an account's balance appears at all, he will find it to the right of Match?.